**We have several organizations under one parent, and I'd like to check which settings are in effect for a particular one. What does the Claude Compliance API offer for that?**

The operation you want is "Get effective organization settings", which retrieves the effective settings for an organization:

```
GET /v1/compliance/organizations/{organization_id}/settings
```

Fill in `{organization_id}` with the organization you want to inspect. The path addresses one organization, so checking several means making a request for each. This endpoint covers settings of the organization itself. Members' personal preferences are served by a different endpoint, `GET /v1/compliance/organizations/{org_uuid}/user_preferences`, which is in beta.